In the calibration template of the `performance-review` skill from Anthropic's human-resources plugin, Calibration Discussion Points lists employees whose rating may need discussion, and gives three example reasons: a borderline case, a first review at level, or a recent role change. Promotion Candidates are justified with evidence of next-level performance. Compensation Actions names an action per employee, chosen from promotion, equity refresh, market adjustment or retention.